Halfway through triaging a cease-and-desist letter, Aiko, counsel at a toy company, finds that her research database has almost nothing on a doctrine the sender cites. She wants to know how she can proceed.

The `/demand-received` skill in the litigation-legal plugin of Anthropic's claude-for-legal repository gives Claude a message for this case. It begins, "The search returned [N] results from [tool]. Coverage appears thin for [cite / doctrine]." Claude then offers four choices and asks which the lawyer would like. She can broaden the search query. She can try a different research tool. She can have the web searched, in which case results are tagged `[web search — verify]` and should be checked against a primary source before relying on them. Or she can leave the `[SME VERIFY]` flag in place and stop there. The choice is Aiko's because accepting lower-confidence sources is a lawyer's decision.